Before the Claude Cookbook's fraud-review notebook for Claude Managed Agents can reach MongoDB Atlas, it needs its Python environment synced and a `.env` file containing the cluster's SRV connection string as `MONGO_URI`. Anthropic auth is added to that file only when it has not been configured already. From the root of the repo, `uv sync --all-extras` handles the environment, and the `.env` file starts as a copy of the example:

```
uv sync --all-extras # from the repo root
cp .env.example .env # then add MONGO_URI (and Anthropic auth, if not already configured)
```